**Which scripts end at the `budget` with Managed Agents async tools**

At its `budget`, a Claude Managed Agents session with async tools loses certain scripts. The server ends a script that makes another call after its first budget error. It also ends scripts it had paused because the agent has a lot of unread output. On a thread where only MCP Tasks run, the server cancels those tasks and ends their scripts. Keeping the erroring and paused scripts requires raising or removing the budget before any open call on their thread gets a result. If the open call waits on you, make the change before answering it.